**My understanding is that long prompts to Claude Sonnet 4.6 or Opus 4.6 get the same rate limits as short ones now that 1M context is generally available. Correct?**

Yes, that matches what Anthropic announced. When the 1M-token context window reached general availability for Claude Opus 4.6 and Claude Sonnet 4.6, Anthropic listed "Full rate limits at every context length" among the changes. In its words, "Your standard account throughput applies across the entire window." An account's normal throughput therefore applied whether a request used a small part of the window or nearly all of the million tokens. This came alongside standard pricing across the full window, with no long-context premium.